**Q: Claude Tag has an authorization server option, a gateway option and a JWT bearer credential. I can't tell them apart. Which one do I want?**

A: Pick according to who verifies what.

- **Authorization server** (the console's label for the connection): you run an OAuth 2.0 authorization server that issues tokens for your APIs. Claude trades its short-lived identity token for one of your access tokens.
- **Gateway**: your own service will verify Claude's identity token on every request, instead of having an authorization server issue access tokens.
- **OAuth 2.0 JWT bearer credential type**: a vendor's API, Salesforce for example, gave you a private key to sign assertions with.

A vendor-supplied private key points to the JWT bearer credential type, and per-request verification by your service points to a gateway.